Rate limits for Claude Opus 4.6 and Claude Sonnet 4.6 applied in full at every context length once the 1M-token context window became generally available. Anthropic listed this among the changes that came with general availability and explained it in terms of throughput: an account's standard throughput applied across the entire window, whether a request was short or close to a million tokens.